A system prompt that stays the same across many Claude requests can be processed once and then read from the cache. To get that behavior with Claude on Google Cloud's Vertex AI, wrap the prompt in a block of type `"text"`, attach the cache marker to the block, and pass the block inside a list. In Python:

```python
params["system"] = [{"type": "text", "text": system, "cache_control": {"type": "ephemeral"}}]
```

The variable `system` is the prompt text. This list-of-blocks form of the `system` parameter, with `cache_control` on the text block, is how prompt caching is applied to system prompts.